Tax season opens, and a receipt-categorizing app goes from a trickle of Claude API calls to a flood within the hour. The developer's alerting was written in early 2025 and watches for status 529 during such surges. After mid-August 2025, the alert stayed silent while requests failed with 429.

Anthropic described this shift on August 11, 2025. Because of acceleration limits on the Claude API, some customers might encounter 429 errors, of type `rate_limit_error`, following a sharp increase in API usage. Previously, similar scenarios had produced 529 errors, of type `overloaded_error`. The trigger named was the sharp rise in usage, and the note applied to some customers, so it was a possibility and not a certainty. The developer updated the app's alerting and error handling so that a sudden ramp-up is also recognized when it appears as 429 `rate_limit_error`.